**Q: One of our designers opened a DM with Claude in Slack and got a greeting right away, even though she never linked a Claude account. I assumed only linked users could get anything from it. Is something misconfigured?**

Nothing is wrong. The Claude Slack app sends its welcome message to any workspace member who opens a direct message with it, and having a linked Claude account isn't a condition. The welcome message is the introduction Claude posts the first time a member opens that direct message. It also suggests public channels that Claude could be added to, and a member who selects **Add to channel** on one of them brings Claude into that channel.